Some users are content to look at outcomes, and others want to see every edit before it takes effect. Eval hill-climbing, the round-by-round improvement of a Claude-powered app against a fixed eval, supports both. Applying the change first and letting the user review what came of it is the default. Presenting each diff for a yes/no ahead of the run is offered as the alternative when the plan is agreed. Whichever the user picks is written to the loop's state file as `_state.json.approve_each_round`.